# How to Find PKCE and OAuth Implementation Details in the Zoom Plugin for Claude

The Zoom plugin for Claude is kept at `partner-built/zoom-plugin` in the `anthropics/knowledge-work-plugins` GitHub repository. It helps with planning, building and debugging Zoom integrations. These steps lead a developer from its OAuth material to implementation details for PKCE, an OAuth technique that has its own example file in the plugin.

**1. Settle the authorization design.** The plugin's slash workflows are implemented as skills under `skills/`. One of them, `/setup-zoom-oauth`, helps you choose the auth model, scopes and redirect flow for a Zoom app.

**2. Open the PKCE example, and expect pointers only.** The file is `skills/oauth/examples/pkce-implementation.md`, part of the plugin's oauth skill. No code appears in it. It sends the reader to two other places for implementation details: a concepts file in the same skill and Zoom's official samples.

**3. Read the concepts file.** The example refers to it as `../concepts/oauth-flows.md`, which is the `concepts/oauth-flows.md` file of the oauth skill.

**4. Go to Zoom's samples on GitHub.** The oauth skill lists four official sample repositories:

- https://github.com/zoom/oauth-sample-app
- https://github.com/zoom/server-to-server-oauth-token
- https://github.com/zoom/server-to-server-oauth-starter-api
- https://github.com/zoom/user-level-oauth-starter

The example gives these as a plain list, with no ranking and no description of what each repository holds, so you will need to open them to see which one fits your app.